**Highlighting evidence without string matching**

A debate-prep tool shows a fetched article beside Claude's summary and highlights supporting passages. The developer currently guesses at them with fuzzy text search. Claude's web fetch tool supplies positions once `"citations": {"enabled": true}` is set on the tool, which is off by default. Text blocks in the response can then carry a `citations` array, and for a fetched text document each entry has type `char_location`:

```json
{
  "type": "char_location",
  "document_index": 0,
  "document_title": "Article Title",
  "start_char_index": 1234,
  "end_char_index": 1456,
  "cited_text": "Artificial intelligence is poised to revolutionize healthcare delivery..."
}
```

`document_index` and `document_title` identify the document, `start_char_index` and `end_char_index` locate the passage, and `cited_text` gives its wording. Some text blocks have no `citations` array, so the rendering code must treat it as optional.